**From a list of strings to 1024-number vectors with `voyage-4`**

A vector of 1024 floating-point numbers is what Voyage AI's `voyage-4` model produces by default for each text you send. Such a vector is an embedding, and comparing embeddings measures how similar texts are in meaning. In Python, pass a list of strings to get back a list holding one vector per string. The call that does this is `vo.embed()`, and the vectors are read from the `embeddings` attribute of its result:

```python
import voyageai

vo = voyageai.Client()
texts = ["Sample text 1", "Sample text 2"]
result = vo.embed(texts, model="voyage-4", input_type="document")
print(result.embeddings[0])  # embedding for "Sample text 1"
```